**Q: Which matter categories does the ip-legal `matter.md` template offer, and how much background goes in?**

The template in the ip-legal plugin's matter-workspace skill (Anthropic's claude-for-legal repository) lists nine choices for matter type: trademark clearance, trademark enforcement, DMCA, patent FTO (freedom to operate), patent infringement, IP clause review, OSS (open source) compliance, portfolio maintenance, and other. The chosen type comes with a one-line rationale.

Background goes under Key facts and is kept to 2–5 sentences. Those sentences cover four things: what the matter is about, who the stakeholders are, what is at stake, and what makes the matter different from the default posture.